A Bundle, in the beta Claude Tag API for Claude Enterprise organizations, is a named set of access that can also carry instructions for Claude. The access can cover connectors, repositories, plugins, credentials, and domains, among other things, and the instructions are optional. A Bundle is put to use by attaching it to a Slack channel or a Slack workspace. Once it is attached, Claude can work with the team's tools in that place.